Praxis AI, which creates AI digital twins of professors, discovered Claude through the Amazon Web Services (AWS) Generative AI Accelerator program and accessed it through the Amazon Bedrock API. CEO David James Clarke IV recalled that the change was simple: "We developed an LLM switcher, and all we had to do was switch our default from OpenAI's GPT-4 to Claude 3.5 Sonnet and it worked like a charm."